# Self-test: the Admin role in the Claude Console on Claude Platform on AWS

**1. Which of these need the Admin role: opening Logs, requesting higher rate limits, archiving a workspace in the Claude Console, viewing rate limits?**

The first three. Admin is also required for the **Compliance** page, where the Compliance API is turned on, for the **HIPAA compliance** card, for setting monthly spend limits, for registering AWS KMS keys, and for creating or renaming workspaces in the Claude Console.

**2. An Admin can't find the HIPAA compliance card. What is the first thing to check?**

The card is for organizations with an active private offer, and it can take a day or more to appear after the offer is accepted. Enabling HIPAA readiness is permanent.

**3. Can an Admin read a prompt on the Logs page?**

No. Log entries exclude prompts and responses. They hold per-request metadata such as time, model, workspace, token counts, and status.

**4. A request finished thirty seconds ago and Usage shows nothing. Is it lost?**

Not necessarily. **Usage**, which reports tokens by model, workspace, and dimension, can lag by a few minutes.

**5. A KMS key is registered. Is it attached to a workspace?**

Not yet. Registration happens under **Encryption keys** at `platform.claude.com/data-controls/retention` while the dropdown at the top shows **Organization**. Attaching is a second step: switch the dropdown to the workspace and pick the key under **Encryption key**.

**6. How do you stop an IAM principal from selecting Admin at sign-in?**

Allow `aws-external-anthropic:AssumeConsole` solely in a statement whose condition sets `aws-external-anthropic:Capability` to `developer`. An additional statement without that condition, such as one allowing `aws-external-anthropic:*`, reopens both roles.